**Hook feedback in Claude Code 2.1.271**

Hook feedback was improved in Claude Code 2.1.271 for four hook types: SessionStart, UserPromptSubmit, PreToolUse and SessionEnd. While one of these hooks runs, the spinner says so and shows the elapsed time. The release also made Esc cancel a prompt that is waiting on a SessionStart hook.